**`hold_key` and `wait`**

`hold_key` and `wait` are timed members of the Claude API computer use toolset `computer_toolset_20260801`. `hold_key` keeps the key or combination named in `text` pressed for `duration` seconds. `wait` takes only `duration` and pauses before the next action, for example while an application loads. Each accepts a `duration` of up to 300 seconds. A `hold_key` input that holds shift for two seconds is:

```json
{ "text": "shift", "duration": 2 }
```